**Where EndConversation isn't available in Claude Code**

EndConversation, the Claude Code tool that ends a session, is missing from several surfaces and providers. By surface, it isn't available in non-interactive `-p` runs, sessions through the Agent SDK TypeScript and Python packages, GitHub Actions, or cloud sessions. By provider, it isn't available on Amazon Bedrock, Claude Platform on AWS, Google Cloud's Agent Platform, or Microsoft Foundry. Sessions signed in through a cloud gateway don't have it either.